An app that needs to know whether a session is archived can read it from the session data in the Claude Agent SDK for TypeScript, version 0.3.325 or later. That release gave the sessions returned by `getSessionInfo()` and by `listSessions()` a field called `archived`. To move a session into the archive or back out, the release supplied a pair of new functions, `archiveSession()` and `unarchiveSession()`.